After TRES Finance balances are validated against DeBank, the outputs directory holds two files. The PDF, made with reportlab, uses landscape A4 pages and shows every wallet table expanded. The HTML version is interactive and dark-themed, offering filter buttons, wallet cards that collapse, and a separate DeFi Positions section per wallet. These reports are produced by tres-asset-balance-validation, a skill from the TRES Finance plugin for Claude Code.